`betas` is an optional argument of the `anthropic_beta_bedrock_agents` data source in the public beta Anthropic Terraform provider. Its type is a list of strings, and its values are sent in the `anthropic-beta` header. They are additions: the data source always sends `managed-agents-2026-04-01` in that header, and the provider's own `betas` setting is sent as well. Its schema entry gives the name and type as follows:

```
betas (List of String)
```